An employee's or contractor's work location can be shown in the output of Anthropic's small-business plugin, but that person's home address cannot. Dates of birth are also barred from every output, whether the output is a chat reply, a spreadsheet or a draft email. Both restrictions are on the never-reproduced list in `small-business/shared/personal-data.md`, the personal-data file that all skills in the plugin share.